`/reload-plugins` is one of several Claude Code operations that install a plugin's declared dependency when it is missing. Beyond the first `claude plugin install`, the others include auto-update of the dependent plugin's marketplace, running `claude plugin install` on the dependent plugin again, and `claude plugin marketplace add`. None of them installs a dependency with a `command` source or runs a dependency's `headersHelper`, so users install those dependencies themselves.